**How do I stop sandboxed commands in Claude Code from altering system config or installing binaries?**

Add those locations to `sandbox.filesystem.denyWrite`, the list of paths that sandboxed commands may not write to. Put this in `settings.json`:

```json
{
  "sandbox": {
    "filesystem": {
      "denyWrite": ["/etc", "/usr/local/bin"]
    }
  }
}
```

Listing `/etc` guards system configuration, and listing `/usr/local/bin` prevents binaries from being installed there. A single leading slash means an absolute path in sandbox filesystem lists, so both entries point at the real system directories. Claude Code enforces the list at the OS sandbox boundary, which means it also binds any subprocess that a sandboxed command launches, such as `npm`.